# Rebrand journal: a new homepage for a live Linked billing app

These notes follow one team moving its live Linked billing app (Claude Platform OAuth, beta) to a new brand. The organization doesn't have invoiced billing, so domain proof and Anthropic's review both apply. It had proven `example.com` at launch.

**Day 1.** On the **Appearance** tab we set the homepage to `https://www.example.net` and clicked **Save changes**. The Claude Console asks for domain proof only after a homepage or redirect URI edit, and it then inspects all of the app's domains, touched or not. It named `example.net`, the hostname with `www.` dropped. Our redirect URI on `auth.example.com` passed, since a proven domain stays proven and covers its subdomains.

**Day 1, later.** We added the TXT record and clicked **Check**. The result was **Not proven**, meaning that DNS hadn't caught up. We closed the dialog box, and nothing was saved.

**Day 35.** The launch slipped. We repeated the edit, and **Check** said that the record had expired: a record lasts 30 days from its first display. Before that point, the Console would have returned the same one. We clicked **Get a new record** and added it.

**Day 36.** The domain read **Proven**. We left the redirect URI on `auth.example.com`, which is allowed off the homepage's domain because our organization has proven `example.com`. After **Save and send**, the status became **In review**, **Who can link** dropped to **Test users only**, and the old **Test users** list returned with its previous members. We added one person to it.

**Approval.** The app went live again. Any eligible customer could link, the list was hidden, and the testing cap rules ended.